**Q: Does anything warn us when our bootstrap endpoint sends the Claude Office add-ins too many skills, or is the truncation silent?**

Both users and admins get a signal. On a third-party deployment of Claude for M365, if the response holds more than 200 different skill names, a note at the top of the Skills list tells the user how many skills the organization has and that Claude can use only 200.

The add-in also sends this warning log record to your OpenTelemetry collector at `{your_url}/v1/logs`:

```text
Bootstrap skill count exceeds cap — truncating
```

On the record, `count` is the number of different skill names in the response, and `cap` is the limit, 200. Your collector might not receive the record for the bootstrap call made when the add-in sets up a new connection.